What Claude does while a Slack guest is in a channel is a Claude Tag setting with three options: `allow`, `channel_only` and `restrict`. In the Anthropic Terraform provider, these options are the nested attributes of `guest_policy`, which is found under `settings` on the `anthropic_beta_claude_tag_slack_channel` resource. A null value removes the channel's stored policy so that it is inherited, although the API can refuse to clear it, in which case the apply fails and changes nothing.